**Vercel Skills CLI and the MCP Apps skill**

The Vercel Skills CLI installs skills across different AI coding agents. A skill is a folder of instructions and resources that an agent loads when relevant. For the MCP Apps skill (`create-mcp-app`), which teaches an agent to create interactive UI applications for the Model Context Protocol (MCP), the command is:

```bash
npx skills add modelcontextprotocol/ext-apps
```